A conversation with Claude may open with a hard design question and continue with quick follow-ups that deserve fewer tokens. How many tokens Claude spends on a response, with thoroughness traded for token efficiency, is controlled by the Claude Platform setting called effort. Changing that level for later turns through a per-message `output_config`, while the prompt cache is kept, is called per-message effort.